Hana builds software for a translation agency. Her first version sends one enormous request through the Claude API asking for a translation, a terminology check, a tone adjustment and a client summary all at once. She wants more accurate output on each part.

A workflow suits this job. It is a predefined series of calls to Claude, and it breaks a big task into much smaller, more specific subtasks. With each step covering a single area, Claude concentrates on one subtask at a time, works more precisely, and generally reaches higher accuracy.

Hana splits her request into four calls: the first translates, the second checks terminology, the third adjusts tone, and the last writes the summary. The accuracy gain is a general tendency and not a guarantee, but each step is now known, so the whole is far easier to evaluate and test.